**Will Anthropic run the OAuth login for my MCP server?**

*I figured that since Claude Managed Agents vaults refresh tokens, I could hand over a server URL and client ID and let the platform do the rest.*

The first step is yours. You obtain the initial access token and refresh token, and the way to do that depends on the MCP server, so consult that server's documentation. Once you have both, store them in a vault credential of type `mcp_oauth`, with the access token in `access_token` and the refresh token in `refresh.refresh_token`.

Anthropic takes over from that point, auto-refreshing through the URL you set in `refresh.token_endpoint`. Hosted MCP servers typically require OAuth bearer tokens rather than the service's native API keys.